**I thought the winning managed source replaced the whole `env` block in Claude Code. Why are variables from our lower-ranked file showing up?**

Because `env` is merged one variable at a time across admin sources, in Claude Code v2.1.223 or later. Each variable takes its value from the highest-priority source that defines it, and lower sources fill in whatever the higher ones leave unset.

The admin sources, highest first, are remote settings, MDM or OS-level policies, and managed settings files. Say your MDM policy and your `managed-settings.json` both define one variable, and only the file defines a second. The first value comes from the MDM policy and the second from the file.

A few variables are exceptions and follow their own rules, so check the per-key exceptions for managed sources before relying on the merge for a particular one.